**Q: Our wrapper has a `can_reconfigure()` guard that returns true when a Managed Agents session is `idle`. Is that check complete?**

It covers one of two requirements. Claude Managed Agents (beta) accepts an update to a session's agent configuration, meaning its `tools` or `mcp_servers`, only when both of these hold:

1. The session's status is `idle`.
2. No workflow run is open.

The first doesn't imply the second, since a session can be `idle` while a run is still open. A paused run counts as open just as a running one does, and in either case the update returns a 400 error. To clear the second condition, send a `user.message` asking the agent to stop its runs, or wait until all of them have ended.